Expecting a reply of around 2,000 tokens from a structured-output request to Claude Opus 5.6 or Claude Sonnet 5.6? Allow roughly 4,000. What the Claude API returns can be less than what the model generated: a response that succeeds may list fewer tool calls than were made, and output that never comes back can still use up the allowance. The parameter that needs this doubling is `max_tokens`.